**Decision guide: minor or major upgrade of the `anthropic` Python package?**

The Anthropic Python SDK is numbered major.minor.patch. Which upgrade you need, and what you should check, depends on your goal and on how your code uses the library.

**You want a newer Claude API version.** Choose a major upgrade. Each request to the Claude API runs against an API version, and the Python SDK uses the one that was current when its major version came out. Staying within a major line keeps you on the same API version.

**You want to stay on your current API version.** Take minor releases within your major line, then answer three questions, because three kinds of incompatible change are allowed in minor versions.

| Question about your code | Why a minor release may affect you |
| --- | --- |
| Do you run a static type checker against SDK types? | Type-only changes that don't break runtime behavior may ship in a minor version. |
| Do you import library internals that are reachable but undocumented? | Technically public internals that aren't meant or documented for external use may change in a minor version. |
| Do you depend on behavior that few other users rely on? | Changes not expected to impact the vast majority of users in practice may be released as minor. |

A yes in the first row means rerunning the type checker after upgrading. A yes in the second is a reason to replace those imports with documented ones. For the third, tests that exercise the unusual path will tell you whether the release touches it.